Provisioners, external data sources and other providers in a Terraform configuration are all able to read credentials out of the environment. An admin credential placed there for the Anthropic Terraform provider is exposed to each of them. The rule that follows for the Claude API is to keep long-lived organization admin credentials off shared runners.